The on-call engineer at a bike-share operator is writing a recovery branch. A Claude Managed Agents (beta) agent analysing station repair logs sometimes gives up on an error, and the session goes idle with `retries_exhausted`. The agent uses dynamic workflows, so its bulk work happens in workflow runs, and the server sends it an ending notice after each one ends.

What the session does next decides the handling. If it goes back to `running` on its own, the agent is taking its turn on a run's notice, and the client simply waits for the next idle.

If the session doesn't resume, the client treats this as a failed agent turn and has two ways forward. It can send a `user.message` so the agent can go on, or it can read each run's result from that run's `workflow_run.status_ended` event. The `retries_exhausted` idle itself is never counted as done.